**What do I put in the prompt so scaffolded apps call Claude Opus 5.6?**

*Our internal tool has Claude build small LLM-powered prototypes. I'd like them all to use Claude Opus 5.6 unless the requester says different. What's the ID, and how do I pass that along?*

The model ID, also called the model string, is `claude-opus-5-6`. It is the value that goes in the `model` parameter of a request. Give Claude the name and the ID together in your prompt:

```text
When an LLM is needed, please default to Claude Opus 5.6 unless the user requests
otherwise. The exact model string for Claude Opus 5.6 is claude-opus-5-6.
```

The "unless" clause preserves the override you described. To default to another model, substitute that model's name and its ID.